# Troubleshooting failed plans and applies on `anthropic_beta_workspace`

These cases cover the `anthropic_beta_workspace` resource of the Anthropic Terraform provider (public beta). Two of them involve `inference_data_privacy`, the argument that sets where retained inference data and transcript copies go and whether Anthropic's human review applies.

**The plan failed after the type was changed from `anthropic_workspace`.** Swapping only the type in a `resource` block does not move a workspace. The plan fails as long as `deletion_protection` is on. Turning it off does not make the move work, because Terraform then archives the workspace and creates another.

**The apply returned a 400 on `inference_data_privacy`.** Check what Anthropic has enabled for the organization. External Storage must be enabled before you set `transcripts_storage` or an `external` `safeguards_storage`. Human review control must be enabled before you set `human_review`.

**An Admin API key cannot set `inference_data_privacy`.** The field takes an OAuth token or an API key belonging to a user or a service account. The one change open to an Admin API key is setting `safeguards_storage` to `none`, provided the organization is on zero data retention and no storage is detached by the change.

**Attaching an encryption key returned an error on Claude Platform on AWS.** There, the customer-managed key in `external_key_id` is validated against the workspace when attached, so a problem in the key policy surfaces on that request. Confirm also that an AWS KMS key is given by its ARN and that your organization's own key is single-Region and in the workspace's Region. A key outside the workspace's AWS account can be attached only by updating an active workspace.